**Quick compliance, flat pass rates**

Calling the advisor more promptly does not always raise scores. With Claude's advisor tool (beta), where an executor model asks a stronger advisor model for strategic guidance, Anthropic reminded Sonnet executors at turn 2 to seek advice. In 74 percent of those attempts the call came right away, yet Sonnet pass rates did not move by any measurable amount in Anthropic's testing. Because an early call can displace a better-timed one, anyone applying this reminder, the mid-conversation nudge, to Sonnet should first find the turn where unprompted advisor calls usually start and place it afterward.